**Q: My tools already have an `input_schema` with types and a `required` list. That's enough to guarantee valid arguments from the Claude API, right?**

No, supplying a schema does not by itself guarantee conformance. On a tool without strict mode, the inputs might carry an incompatible type, such as the string `"2"` where your function expects the number `2`, or a required field might be left out altogether. Either mistake breaks the function and surfaces as a runtime error.

Reliable agentic systems need guaranteed schema conformance, which is the reason strict tool use exists. Set `strict: true` on the tool definition, and the parameters are guaranteed to be type-safe when the response's stop reason is `tool_use`.